**Which calls get an `await` when I read a Claude Managed Agents session in TypeScript while workflow runs are going, and how do I get out at the end?**

Await both SDK calls, the stream first and the send second, then iterate with `for await`. With Claude Managed Agents (beta):

```typescript
const openRuns = new Set<string>();
const stream = await client.beta.sessions.events.stream(session.id);
await client.beta.sessions.events.send(session.id, {
  events: [{ type: "user.message", content: [{ type: "text", text: task }] }],
});
loop: for await (const event of stream) {
  switch (event.type) {
    case "workflow_run.created":
      openRuns.add(event.workflow_run_id);
      break;
    case "workflow_run.status_ended":
      openRuns.delete(event.workflow_run_id);
      break;
    case "session.status_idle":
      if (openRuns.size === 0 && event.stop_reason.type === "end_turn") break loop;
      break;
    case "session.status_terminated":
      break loop;
  }
}
```

Getting out takes the `loop` label. An unlabeled `break` exits only the `switch`, and iteration continues with the next event, while `break loop` ends the `for await`. Handle `budget_reached` and `retries_exhausted` yourself in the idle case.